A technical lead at a small company is asked to assess a codebase from a vendor she barely knows. She wants to scan it for vulnerabilities but doesn't fully trust what might be sitting in the repository.

The security policy of the Claude Security plugin for Claude Code says to sandbox the whole session first. The plugin runs under the user's permissions with no isolation of its own and does not try to stop a hostile repository from influencing a scan. The policy suggests sandbox-runtime, at https://github.com/anthropic-experimental/sandbox-runtime, which enforces filesystem and network restrictions at the OS level without a container. Its own README covers how to run Claude Code inside it. She follows that README, starts Claude Code within the sandbox, and only then runs the scan.